A public library's local history project has Claude write a town chronicle long enough to stop three times. The volunteer developer's loop appends a fresh `assistant` entry to `messages` after every stop.

Resumable Messages (Claude API beta, `resumption-2026-10-08`) treat all of those responses as one assistant turn, continued with a resumption token. The turn gets one `assistant` message, placed last in `messages`, and the complete blocks from each later response join it. When no block of the paused turn is complete yet, `messages` stays unchanged. In Python, where `paused` is the final message of the latest stream and the list starts with one `user` message:

```python
if paused.content:
    if messages[-1]["role"] == "assistant":
        messages[-1]["content"] = [*messages[-1]["content"], *paused.content]
    else:
        messages.append({"role": "assistant", "content": paused.content})
```

The next request sends this list with the newest token in `resumption.token`. When the turn finishes with `end_turn`, the last response's `content` joins the same message.